Generally 10–14 business days is the counter-notice watch date to log after a DMCA takedown notice goes out. It is one of seven items kept on file after submission. The others are which service provider received the notice, the address or web form URL of the designated agent used, the submission date, any confirmation ID that came back, the targeted URLs, and the refreshed legal hold. The takedown skill of the ip-legal plugin in Anthropic's claude-for-legal repository has Claude put all of them in a post-send record at `<matter-folder>/takedown/<slug>/submission.md`.